Improvement across rounds of a Ralph loop comes from saved work, since the prompt stays identical. An attempt by Claude to exit causes the same prompt to be returned for another iteration, and what Claude did earlier remains visible in the files and the git history. Claude is told all of this up front, along with a request to work on the task, in the text of the `/ralph-loop` command from the Ralph Loop plugin for Claude Code.